Some pairs of Claude API requests say nothing about whether earlier reasoning stays valid. Models with preserved thinking, Claude Mythos 5.1 and Claude Haiku 5.5 included, verify thinking blocks that are sent back to them, and a request carrying none gives the check nothing to examine. Harnesses that strip thinking commonly produce such pairs, as does the opening pair of every conversation. To recognize one in `prefix_diff.py` output, look for a count of 0 in this line:

```text
replayed thinking blocks in the later request: N
```